Every new hire at Devon's fintech startup spends part of the first day working through a wiki checklist to add the company's formatter and deployment helper to Claude Code. Devon, the platform lead, wants both present without anyone touching a checklist.

Managed settings handle this. They are the policy file or server-delivered policy that each machine in an organization reads, and two keys must be set together. `extraKnownMarketplaces` registers a marketplace, meaning a catalog of plugins, on each machine. `enabledPlugins` names the plugins to install and enable from that marketplace.

```json
{
  "extraKnownMarketplaces": {
    "your-marketplace": {
      "source": { "source": "github", "repo": "your-org/your-marketplace" },
      "autoUpdate": true
    }
  },
  "enabledPlugins": {
    "code-formatter@your-marketplace": true,
    "deploy-helper@your-marketplace": true
  }
}
```

The first key tells Claude Code where the catalog lives, and the second picks the two plugins that Devon's whole fleet receives.